Among the learning topics of "Claude for Investing Teams," an on-demand webinar from Anthropic, is how Claude works both inside and across Excel, PowerPoint, Word and Outlook. The use cases given as examples are deal screening, going from diligence to the investment committee (IC), portfolio monitoring, and reporting and communications with limited partners (LPs). The intended viewers are professionals at private-markets firms.